# How to Turn On the Candid Connector in Claude

The Candid connector lets Claude research nonprofits, discover grants and analyze the philanthropic sector using Candid's records on 1.9M+ nonprofits and foundations, its expert knowledge resources and its Philanthropy Classification System taxonomy. It relies on Claude's support for remote connectors. The connector is currently a beta release, and its core functionality is available.

## Before you start

- You need a paid Claude plan. All paid plans qualify.
- Basic search costs nothing extra on a paid plan.
- You do not need a separate Candid account for basic search. Some advanced features may ask for additional authentication.

## If you are an organization owner on a Team or Enterprise plan

1. Go to **Admin settings > Connectors**.
2. Select **Browse connectors**.
3. Search for **Candid** and select it.
4. Select **Add to your team**.

## If you are an individual user

1. Go to **Settings > Connectors**.
2. Select **Browse connectors**.
3. Search for **Candid** and select it.
4. Follow the instructions to enable the connector.

The two paths share their middle steps and differ at each end. An owner begins in Admin settings and finishes with Add to your team, while an individual begins in Settings and finishes by following the enabling instructions.

## Try it

Once Candid is enabled, a request such as "I'm new to grant writing. What are best practices?" has Claude search Candid's learning and help sources for expert guidance, training materials and relevant articles.